Oskar added a marker to a short greeting prompt so that Claude would reuse its work. His requests succeed with no complaint, but he cannot tell whether any reuse is happening.

A clean response proves nothing about prompt caching. Content under the minimum length is simply processed without caching, and no error is returned. The minimum depends on the model; for Claude Haiku 4.5 it is 4,096 tokens, summed across all messages and blocks being cached. To check, Oskar looks at the response's `usage`: if the content was too short, `cache_creation_input_tokens` and `cache_read_input_tokens` will both be 0. A message like "Hi there!" with `"cache_control": {"type": "ephemeral"}` is far below the threshold, so he should save breakpoints for long, stable content such as system prompts and tool definitions.